**Q: I was under the impression that the TypeScript Agent SDK ignores settings files unless I opt in. So why is my `query()` call picking up my `.claude/settings.json`?**

Loading them is the default. If the `settingSources` option is omitted or `undefined`, `query()` reads the same filesystem settings the Claude Code CLI does: user (`~/.claude/settings.json`), project (`.claude/settings.json`) and local (`.claude/settings.local.json`). Your call is behaving as designed.

To change that, set `settingSources` yourself, either to a list of the sources you want or to an empty array for none of the three. Keep in mind that the option doesn't cover everything, since some inputs are read whatever value you give it.